Claude for PowerPoint, the add-in for Pro, Max, Team, and Enterprise plans, builds new slides from a client or corporate template. The user begins with the template already loaded in PowerPoint and then describes what is needed, for example "Add an executive summary slide using the one-column content layout." The add-in reads the deck's template, respects its formatting rules, and generates slides with the correct layouts, fonts, and colors from the slide master.